**How to detach SCIM before changing identity providers in Claude or Claude Console**

These steps open an identity provider (IdP) switch for a Claude Team or Enterprise organization, or a Claude Console organization, that already has single sign-on (SSO) and uses SCIM, the mechanism by which the IdP syncs and manages users automatically. If your parent organization is enrolled in Centralized Management, parent Owners and Admins handle identity providers, SSO certificates, and verified domains at admin.claude.com instead.

1. **Stop the pushes at the current IdP.** On the IdP's side, stop Create/Update events. This keeps sync signals from being sent while you migrate.
2. **Wait approximately one hour.** The wait is counted from the time you disabled the pushes.
3. **Set provisioning to "Invite only".** Open the "Identity and access" page and change the provisioning mode under Global SSO Configuration. Do this on all connected organizations:
   - Claude: claude.ai/admin-settings/organization
   - Console: platform.claude.com/settings/identity
4. **Delete the directory.** Click "Manage SCIM" > "Delete Directory."

Nobody is removed by step 3. Switching to "Invite only" ends SCIM's automatic management of users, so members remain in the organization and are simply no longer subject to SCIM events.

Step 4 relies on step 3 being finished. While the organization is in invite only mode, deleting the directory triggers no directory sync events, and that includes user deprovisioning. Confirm that every connected Claude and Console organization shows "Invite only" before you click "Delete Directory."

With the directory gone, the migration continues with deleting the old SSO connection, verifying the deletion, setting up the new IdP, and re-enabling provisioning.